Claude in Chrome was changed in Claude Code 2.1.260 to follow the organization's Claude in Chrome admin setting. When an admin turns that setting off, three things become unavailable in Claude Code: the `--chrome` flag, the `/chrome` command and the browser tools.